# Review of a proposed Claude Code cloud scheduled task

**Proposal under review:** a cloud scheduled task (formerly a routine, in research preview) on Anthropic-managed infrastructure. It has one repository and runs as threads in a project. It reads bug reports from Slack, files Linear issues, calls an MCP server that the author added with `claude mcp add`, and pushes fixes.

**Slack and Linear: accepted.** Scheduled tasks can read from and write to external services on each run through connected MCP connectors, which are the claude.ai integrations on the account.

**"The local MCP server will show up in the connectors list": incorrect.** `claude mcp add` stores the server on the author's machine, not on the claude.ai account. A committed `.mcp.json` can declare the server for a single-repository task, but that route is closed when the task runs as threads in a project, as this one does. Add the server as a connector at claude.ai/customize/connectors.

**"Every run begins in auto mode": incorrect here.** Auto mode lets a classifier model allow or block actions in place of a person's approval. In a project, a run can continue an existing thread, and that run keeps the permission mode the thread is in at the time.

**"Our ruleset on `main` stops the task from pushing there": verify.** Branch protection rules and rulesets on GitHub are the right control for push targets. On Anthropic-managed infrastructure, GitHub applies them to the GitHub access the author connected, so a rule that this access can bypass doesn't block the push. The same holds for self-hosted runs that push through Anthropic's git proxy. A self-hosted run that uses git credentials provided by the deployment is checked against those credentials.